**Troubleshooting setup problems with the Anthropic TypeScript SDK**

Check these conditions when code built on `@anthropic-ai/sdk`, the TypeScript and JavaScript library for the Claude API, does not work in a particular environment.

**Tests fail under Jest.** Look at the Jest version and the test environment. Support starts at Jest 28 and covers the `"node"` environment only. A suite configured for `"jsdom"` is unsupported at this time, so move the tests that touch the SDK to `"node"`.

**The client does not work in a web page.** Browser use is turned off by default. The reason is to keep your API credentials from being exposed, so this behavior is intended.

**The target is a React Native app.** React Native is not supported at this time. Developers interested in other runtime environments can open or upvote an issue on the `anthropics/anthropic-sdk-typescript` GitHub repository.

**The runtime may be too old.** Compare it with the minimums: Node.js 20 LTS (and only versions that have not reached end of life), Deno v1.28.0, Bun 1.0 and Nitro v2.6. Later versions qualify. Cloudflare Workers and Vercel Edge Runtime are also supported.

**The key is scoped to the organization.** With a personal or service account key scoped to the organization, the request should name a workspace. Send the workspace ID in the `anthropic-workspace-id` request header, for which the TypeScript SDK has a per-request option.